**Q: What did Claude Code add for VS Code users between versions 2.1.10 and 2.1.19?**

Four releases in that range carried VS Code additions:

- Version 2.1.10 added an install count display to plugin listings and a trust warning when installing plugins.
- Version 2.1.14 added the `/usage` command, which displays current plan usage.
- Version 2.1.16 added native plugin management support. It also let OAuth users browse and resume remote Claude sessions from the Sessions dialog.
- Version 2.1.19 enabled session forking and rewind functionality for all users.

The remote session feature in 2.1.16 was specified for OAuth users, while the forking and rewind change in 2.1.19 applied to everyone.